**Q: Our campaign has audio spots, a video and some images. My understanding is that the Spotify Ads API plugin can upload all three kinds. Have I got that right?**

You have. The Spotify Ads API plugin in the Claude plugin marketplace includes a component named `assets`, which works with Spotify Ads API creative assets, the media files used in ad campaigns. The types it covers are audio, video and images, so your spots, video and pictures all fall within its scope. Uploading is one of three jobs it does: `assets` also lists creative assets and manages them.